**Q: With the commerce-builder plugin for Claude Code, I gather I have to memorize the slash commands or nothing happens. What are they?**

Memorizing them isn't necessary: each commerce-builder command also runs when your request matches its description, so naming it is optional. The plugin, which comes from the anthropics/commerce-agents repository, has four commands. For a new project, start with a command like this:

```
/scaffold-commerce-agent a shopping assistant for our store
```

It asks about your stack, plays the plan back to you, and builds the project. `/add-commerce-flow` and `/author-commerce-evals` continue from there. If you already have an agent, `/review-commerce-agent` starts from that existing agent instead.